**How do I enable Code Mode in Claude Code just to test it? I'm on a Mac, and my coworker uses PowerShell.**

Code Mode, the experimental Claude Code feature where Claude writes JavaScript to make several tool calls at once, is off by default. An environment variable switches it on: set `CLAUDE_CODE_EXPERIMENTAL_CODE_MODE` to `1`. For a trial, set it in the shell. On macOS, Linux or WSL, one line does it:

```bash
CLAUDE_CODE_EXPERIMENTAL_CODE_MODE=1 claude
```

Your coworker sets the variable in Windows PowerShell and then launches Claude Code:

```powershell
$env:CLAUDE_CODE_EXPERIMENTAL_CODE_MODE = "1"
claude
```

Both of you need Claude Code v2.1.323 or later (newer for some setups), the native build, and an interactive terminal session. On Windows, Git for Windows must be installed too.